**Questions and answers about Anthropic's "Claude Code: Advanced" workshop**

*Do participants practice on real code?*
According to Anthropic, yes. It tells participants, "You'll work in a real codebase the whole time."

*Is there anything to bring back to a team's repositories?*
Anthropic says that attendees finish with configurations they can commit to their repos that same afternoon.

*What does the workshop teach about CLAUDE.md?*
Writing CLAUDE.md well is part of "Context that compounds," the topic on engineering the context Claude works with. The coverage extends to nested, per-directory memory.

*What else falls under that topic?*
Two more things do. Plan Mode is taught for high-stakes changes, and skills are taught as a way to convert a team's tribal knowledge into something that Claude knows.

*How does the workshop treat control over what Claude does?*
The topic "Guardrails you can trust" covers permission modes and hooks in Claude Code. Anthropic's description is that they "enforce your rules deterministically," and it ties this to autonomy: with the rules enforced, a user can let Claude do more on its own.

*Which orchestration techniques are included?*
The "Agent orchestration" topic lists four:

- subagents
- custom agents
- parallel sessions with git worktrees
- loops for long-running work

*Does it cover choosing among them?*
It does. Alongside the four techniques, the topic includes the judgment needed to decide when each one is the right choice.